**Briefing: Questions a Ruby Team Might Ask About the Ruby LSP Plugin**

*What is it, and what is it based on?*
Ruby LSP is a Claude marketplace plugin that brings the Ruby Language Server into Claude Code. A language server is a program that analyzes code on behalf of another tool, and this one supplies code intelligence and analysis for Ruby projects. Shopify's open-source Ruby LSP implementation is its foundation.

*What does the environment need?*
Besides the plugin itself, the listing calls for Ruby 3.0+ to be available. The server is distributed as a gem, which is a Ruby package. A user either runs `gem install ruby-lsp` or adds `gem 'ruby-lsp'` to the Gemfile.

*Which problems does it report?*
The listing says that the analysis features surface syntax errors and linting violations, and that both appear inline. A linting violation is code that breaks one of the rules applied by a code checker.

*When does formatting happen?*
Code can be formatted on save or on demand, with the aim of keeping it consistent. Two more specific abilities are included. Range formatting applies to a portion of a file instead of all of it, and on-type completion supplies Ruby's `end` tokens as code is typed.

*Can it be extended?*
It can, through an extensible add-on system. The listing names Ruby LSP Rails and RSpec as supported and states that other community extensions are supported too.